**Ironclad Contracts: an overview of the Claude plugin**

Ironclad Contracts is a plugin in the Claude marketplace, found at claude.com/marketplace/plugins/ironclad. Its tagline names two purposes: "Plain language search for faster contract answers and manage your contractual obligations". One half of the plugin finds contracts, and the other half keeps track of the obligations attached to them.

The plugin works through Ironclad's MCP server. An MCP (Model Context Protocol) server is the component that gives Claude a set of tools to call in an outside system, in this case Ironclad. Through that server, Claude can search a user's Ironclad contract repository and workflows when the user asks a question in everyday wording. Ironclad says the right contracts and answers come back instantly.

This search is an extension of Ironclad's own contract search. Results are scoped automatically to the permissions of the person asking, so what Claude returns depends on each user's access in Ironclad. According to Ironclad, the effect is that a team spends less time searching and more time acting on what it finds.

The server exposes six tools:

- `conversational_search`
- `create_obligation`
- `get_obligation`
- `list_obligations`
- `list_obligation_types`
- `update_obligation`

The names follow the plugin's two purposes: the first refers to search, and the remaining five refer to obligations. Ironclad's Obligation Management tools require the Obligations add-on.